SEP-2243 (created 2026-02-04), the MCP proposal that mirrors request body fields into HTTP headers on Streamable HTTP, rejected a specification-level rule such as "omit headers exceeding 8192 bytes." If a client left out an oversized header, servers and intermediaries that route on it would have to parse the body or reject the request, undermining the purpose of the headers. The threshold would also be arbitrary, SDK maintainers would have to implement and test limit checks, and HTTP already has status codes `413` and `431` for oversized headers. The current MCP specification supersedes this Final record where they differ.